**On Claude Opus 4.5, old thinking blocks stay in my context by default. What feature changes that, and does it also work the other way around?**

The feature is thinking block clearing, and it works in both directions. Each model on the Claude API has a default for thinking blocks from previous assistant turns. Claude Opus 4.5 keeps them, so they count toward the context window like other input tokens, while Claude Haiku 4.5 has them stripped automatically when you pass them back. Thinking block clearing overrides whichever default applies. You can use it to clear earlier thinking on a model that keeps it, such as Claude Opus 4.5, or to keep earlier thinking on a model that strips it.